Some agent tasks on the Claude API are expensive to lose: one truncated attempt wastes what was spent on it and has to be counted as a failure. For such work the output limit need not stay at the usual agentic setting of 64,000 (or at the value that the model's Effort documentation recommends in its place). The ceiling is the model's maximum output. At 64,000 and above, the response should be streamed. The limit being raised is the `max_tokens` request parameter.